# Worked example: switching key algorithms for MCP Registry DNS authentication

Priya publishes a server to the official MCP (Model Context Protocol) Registry, which is in preview, and authenticates with `mcp-publisher login dns` for `example.com`. Her domain carries a proof record, the TXT record that declares her signing algorithm in `k=` and her public key in `p=`:

```bash
dig TXT example.com +short
# "v=MCPv1; k=ed25519; p=CmELkdW27Q+pySZRD1ezkXAG/SbeDhGWAjtuKKMKixg="
```

She has never passed `--algorithm`. Her logins worked because the flag falls back to `ed25519`, which is what her record declared.

She now regenerates her keypair using `ecdsap384`. Two things need to change before a login can succeed.

**The published record.** DNS still advertises the old algorithm and the old public key, so retrying at this point cannot work. Priya publishes a TXT record with `k=ecdsap384` and the new public key at the exact domain she passes to `--domain`, waits for DNS propagation and cached responses, and runs the `dig` command again to confirm it. Had she been using `mcp-publisher login http`, she would have rewritten the `mcp-registry-auth` file served under `/.well-known/` instead.

**The login command.** Her old command has no `--algorithm` flag, so it would still select `ed25519`, and the Registry would reject the attempt against a record reading `k=ecdsap384`. She sets `--algorithm` to `ecdsap384`.

On the next run she checks that the `Expected proof record:` line printed by `mcp-publisher` has the same `k=` and `p=` values as the record in DNS. Once the old key is no longer in use, she removes its MCPv1 record and leaves TXT records for other services in place.